**Q: I heard Anthropic built a research system out of several agents. How does it handle a query, and did the approach improve anything?**

Anthropic's research team documented the system in "how we built our multi-agent research system," and the January 23, 2026 article "Building multi-agent systems: When and how to use them" summarizes it. A lead agent analyzes the query and spawns multiple subagents to investigate different facets in parallel. Each subagent searches independently, then returns distilled findings. On results, Anthropic reported that multi-agent search showed substantial accuracy improvements over single-agent approaches, and it attributed the gain to allowing exploration across larger information spaces.